**The run's results looked odd and I want to inspect the code behind it. How do I get it?**

Ask the agent that wrote it. In Claude Managed Agents (beta), a workflow is the program that an agent writes to run many agents, and the agent can print it for you. Timing matters: wait until the run has ended (its `workflow_run.status_ended` event has arrived) and the session is `idle`. Then send a `user.message` such as this one:

```text
Print the workflow that you started the run with, word for word, in one code block. Do not start another run.
```

The message asks for two things, a word-for-word copy of the workflow and no new run.